`client.beta.organization.claude_tag.bundles.plugins` is a beta resource in the Anthropic Python SDK with two methods for a Claude Tag bundle's plugins. `retrieve(bundle_id)` reads them by sending GET /v1/organizations/claude_tag/bundles/{bundle_id}/plugins. `update(bundle_id, **params)` changes them by sending POST to that identical path. Whichever method is called, the return value is a `BetaClaudeTagBundlePlugins` object. In this example, `client` is an SDK client and `params` is a dictionary of request parameters:

```python
plugins_api = client.beta.organization.claude_tag.bundles.plugins

current = plugins_api.retrieve(bundle_id)           # GET
changed = plugins_api.update(bundle_id, **params)   # POST
```